# Reference: app-specific limits of Claude for Google Workspace

Claude for Google Workspace is the beta extension that edits Google Docs, Sheets, and Slides files from a Claude sidebar. Each app has its own limits, listed here with the step that gets around each one.

| App | Limit | What to do |
|---|---|---|
| Docs | Comments can't be read, replied to, or resolved | Paste the comment into the chat for Claude to act on |
| Docs | Existing suggestions can't be accepted or rejected | Decide on them yourself |
| Docs | Claude's changes are direct edits, not suggestions | Use "Ask before edits" mode to review each change first |
| Docs | Tabs can't be created, renamed, or reordered | Manage tabs yourself |
| Sheets | Connected Sheets tabs can't be read or edited | Use Data, Data connectors, Extract to pull rows into a regular tab |
| Slides | Claude's charts don't update when numbers change | Ask Claude to regenerate the chart |
| Slides | Existing linked charts can't be refreshed | Click "Update" on the chart after changing the source sheet |
| Slides | Images from a web address need approval | Approve the insertion each time |

A few rows need context. The tab limit in Docs concerns structure only, since Claude can read and edit the content of every tab. Connected Sheets tabs are the ones that hold live BigQuery data. The two chart rows describe different objects: a chart that Claude creates is inserted as an image with no link to Sheets, whereas a linked chart already in the deck is updated from its source sheet by you.